Two needs come up when working with Claude inside Microsoft 365 apps: giving Claude context from outside sources, and keeping a recipe for a task so that it can be used again. Claude for M365, whose add-ins run in Excel, PowerPoint, Word, and Outlook, addresses external context and reusable task recipes through the features named Connectors and Skills.